Three environments, each with its own namespace, run subtitle-timing agents for a streaming distributor on self-hosted Claude Managed Agents. Preparing to swap in a restored database on Kubernetes, the operator ran the shutdown commands once and still sees sandboxes in the other two namespaces.

These commands apply per environment. Run them once for each, with that environment's namespace after `-n` in place of `cma`:

```bash
kubectl -n cma scale deployment cma-dispatcher --replicas=0
kubectl -n cma wait --for=delete pod -l anthropic.com/role=dispatcher \
  --field-selector=status.phase=Running --timeout=2m
kubectl -n cma delete pod -l anthropic.com/role=sandbox
```

The first scales down the dispatcher, the component that manages sandboxes. The second waits up to 2 minutes for its running pods to be deleted, and the third ends the sandbox pods. Stop the servers next and rename the databases only after that, or sessions created since the backup can lose their files before you copy them.